Marisol runs a small catering business and signed in to Google from Claude last week. Today she opens a new chat, asks about her menu costing spreadsheet, and wonders how Claude is supposed to look at her files in this particular conversation.

The Google Drive connector, which lets Claude search, read, and create files in Drive, is connected once and then turned on in each conversation where it's wanted. Marisol selects **+** at the lower left of the message box and looks for **Google Drive**, which is listed under **Connectors** or **Plugins**. She turns it on.

From there she can type a question that depends on her files, such as which dishes in the costing sheet cost the most, or she can ask Claude to create a file in her Drive.